Kofi, a data analyst, built a plugin for his department and added it to Claude in his company's Enterprise organization. It was blocked. He has reread every file and believes the verdict is a mistake, but he is an ordinary member without administrative rights.

When a member thinks Claude's skill and plugin security scan has wrongly blocked a skill or plugin, the route is to ask someone in the organization who can allow the version past the scan. That person is an Owner or Primary Owner, or someone with a custom role that has **Libraries** set to **Can manage**. They should read the files and allow the version only if they trust its source. Some scan results can't be allowed. Kofi gains nothing from re-uploading unchanged files, since they produce the same result.